# Code review: a Python helper that changes effort on Claude Sonnet 5.5

The change under review uses per-message effort, the Claude API beta that sets a new effort level through a `system` message in `messages`.

```python
history.insert(1, {"role": "system", "content": [], "output_config": {"effort": "low"}})

response = client.beta.messages.create(
    model="claude-sonnet-5-5",
    max_tokens=4096,
    output_config={"effort": "high"},
    thinking={"type": "between_tools"},
    messages=history,
    betas=["mid-conversation-output-config-2026-07-01"],
)
```

**Already correct.** The three required parts are present: a system message with empty `content` and the level in `output_config.effort`, the beta header, and a top-level value that stays at the `high` used on earlier requests.

**Blocking: the thinking setting.** On Claude Sonnet 5.5, `between_tools` combined with an effort change returns a 400 error saying effort cannot change when thinking is disabled. Claude Opus 5 and Claude Haiku 5.5 fail the same way with `{"type": "disabled"}`. Remove the `thinking` field or send `{"type": "adaptive"}`. In the C# and Go SDKs, that field is named `Thinking`.

**Blocking: the insert position.** Index 1 lands among turns that were already sent. The message should go after all of them and stay there on later requests. On models with preserved thinking, an earlier insertion, a move or a removal invalidates the thinking blocks that follow the message. How the API treats those blocks is covered under `prefix_mismatch_behavior`.

**Check before merging.** If the effort message can end up beside a `system` message that has content, both of them have to satisfy the placement rules for mid-conversation system messages.

Revised version, where `user_text` is the new user input:

```python
history.append({"role": "system", "content": [], "output_config": {"effort": "low"}})
history.append({"role": "user", "content": user_text})

response = client.beta.messages.create(
    model="claude-sonnet-5-5",
    max_tokens=4096,
    output_config={"effort": "high"},
    thinking={"type": "adaptive"},
    messages=history,
    betas=["mid-conversation-output-config-2026-07-01"],
)
```